**System messages carry more weight, so I forward everything through them mid-loop, including what my end user says. Good idea?**

Only for content that is yours. In a Claude API tool loop, an updated value that comes from you, the operator, can go in a `role: "system"` message instead of the user message, on models that accept mid-conversation system messages. Claude treats such a message as coming from the operator.

Your user's words are a different case. After tool results, Claude Sonnet 5.5 and Claude Haiku 5.5 can take a user's words in a system message for a prompt injection and ignore them. Pass those words as a text block after the last `tool_result` in the user message, added before that message is sent.